**Decision guide: choosing a template in the playground skill**

The `playground` skill in Anthropic's claude-plugins-official repository builds playgrounds, which are single-file HTML tools where a user changes controls, watches a preview and copies out a prompt. Two decisions come before any HTML is written.

**Does the request call for a playground?** The skill applies when a user asks for an interactive playground, explorer or visual tool for a topic. The strongest cases are those whose input space is large, visual or structural and hard to put into plain text.

**Which template matches?** Claude identifies the playground type from the request and loads one of six files from `templates/`:

| If the request concerns | Load |
|---|---|
| Visual design decisions: components, layouts, spacing, color, typography | `design-playground.md` |
| Data and query building: SQL, APIs, pipelines, regex | `data-explorer.md` |
| Learning and exploration: concept maps, knowledge gaps, scope mapping | `concept-map.md` |
| Document review: suggestions with an approve/reject/comment workflow | `document-critique.md` |
| Code review: git diffs, commits and PRs with line-by-line commenting | `diff-review.md` |
| Codebase architecture: component relationships, data flow, layer diagrams | `code-map.md` |

**What if nothing matches?** A topic that fits no template cleanly does not stop the work. The skill tells Claude to use the closest template and adapt it. Once the template has been followed and the file written, Claude runs `open <filename>.html` so that the playground launches in the user's default browser.